When the same set of people should handle Claude Tag setup for several Slack channels on the Enterprise plan, one group can be made channel manager of each. Nobody's access level changes when the group is added, and the role is effective only for members on **Custom roles**. Individuals added directly take another route and land in the channel's default group. The groups available to pick are the ones at `claude.ai/admin-settings/groups`.